# How to move a Messages API integration to Claude Sonnet 5.6: effort and thinking settings

Effort, set as `output_config.effort` in the Claude Messages API, governs how many tokens Claude spends on a response. Claude Sonnet 5.6 has adaptive thinking permanently on, which makes effort the main control over how much the model thinks and what each request costs. Three settings need checking during migration.

**1. Remove any thinking-off switch.** A thinking type of `"disabled"` or `"between_tools"` gets a 400 error from Claude Sonnet 5.6, whichever effort level accompanies it. If you ran your earlier model with thinking off, leave out the `thinking` field (`Thinking` in the C# and Go SDKs) and begin at `low` effort, as in this Python request:

```python
import anthropic

client = anthropic.Anthropic()

response = client.messages.create(
    model="claude-sonnet-5-6",
    max_tokens=4096,
    messages=[{"role": "user", "content": "Summarize the main uses of message queues"}],
    output_config={"effort": "low"},
)
```

**2. Retest the effort level.** The levels are calibrated differently from those of Claude Sonnet 5.5. The default also dropped: it is `medium`, one level below earlier Sonnet models that support effort, so a request with no effort value now runs lower than it did before.

**3. Leave room for thinking.** Thinking tokens count toward `max_tokens`, which is spelled `maxTokens` in Java and PHP and `MaxTokens` in C# and Go. Claude Sonnet 5.6 can use up the limit before it writes an answer, and `max` effort makes that more likely. Two remedies exist: choose a lower effort level, or raise the limit, which can go up to 128,000 tokens. Stream the response when the limit is large.